`is_error` is a boolean on `SDKResultMessage`, the final result message in the TypeScript Agent SDK. It can be `true` even when `subtype` is `"success"`, which happens when the turn ended in an error such as a failed API request. The `success` subtype alone therefore doesn't prove that the turn succeeded, and code should test both fields.

```typescript
import { query } from "@anthropic-ai/claude-agent-sdk";

for await (const message of query({ prompt: "Hello" })) {
  if (message.type === "result" && message.subtype === "success" && !message.is_error) {
    console.log(message.result);
  }
}
```